**Letting a schema field be null in an OpenAI SDK request to Claude**

Imagine an order schema with a coupon code string, a quantity number, a list of tags, and an address object, sent as `response_format` through Anthropic's OpenAI SDK compatibility layer. The string, the number, and the array can each be marked with the keyword `nullable`, as can booleans and enums. Putting `nullable` on the address object returns a 400 error. The same error results if the keyword stands beside `$ref`, `anyOf`, or `allOf`, or is nested inside `allOf`.